Teachers using an essay-feedback tool complained that the same essay drew slightly different comments on two runs. Out of old habit, the developer added `temperature` with a value of 0 to the request. The tool runs on Claude Sonnet 5.5, and the very next call came back as a 400 error. Swapping in `top_k` failed the same way.

Claude Sonnet 5.5 does not accept these parameters. Setting `temperature`, `top_p`, or `top_k` returns a 400 error, and any one of the three is enough to trigger it, so trading one for another cannot help. The fix is to delete all three fields from every request sent to `claude-sonnet-5-5`. For work on the feedback itself, the developer can turn to the guide Prompting Claude Sonnet 5.5, which covers behavioral differences and prompting patterns specific to this model.